**Why a programmatic tool result request can be rejected**

If the Claude API refuses a request that returns results to paused code, check whether it identifies the container where that code is waiting. Programmatic tool calling runs Claude's tool-calling script in a code execution container, using tool version `code_execution_20260120` or newer, and the paused response reports that container:

```json
"container": {
  "id": "container_xyz789",
  "expires_at": "2026-01-20T14:30:00Z"
}
```

As long as calls from the script are unanswered, sending this `id` back is mandatory. With the Python SDK, it goes in the `container` argument of `client.messages.create`, written as `container="container_xyz789"`.